One Claude API request may need a different timeout or retry count from the rest of an application's calls. The Anthropic Python SDK handles this without changing the existing client: the new values go into a method call placed between the client and `messages.create`, and they apply to that request alone. That method is `with_options()`, shown here with `timeout=5.0` and `max_retries=5`.

```python
import anthropic

client = anthropic.Anthropic()
client.with_options(timeout=5.0, max_retries=5).messages.create(
    model="claude-opus-5-6",
    max_tokens=1024,
    messages=[{"role": "user", "content": "Hello"}],
)
```